**I'm new to Bedrock. I just deployed Claude apps gateway in a fresh AWS account, my IAM policy looks right, and I still get `403 AccessDeniedException`. Did I skip something?**

Probably an account-level step. Two causes of this 403 have nothing to do with IAM. The AWS account may not have submitted Anthropic's one-time use case form, or the AWS Marketplace subscription that starts automatically on the account's first invoke may not have finished yet.

Submit the use case form from the Model catalog in the Amazon Bedrock console. If you only just submitted it, or this is the account's first invoke, retry after a few minutes. Should the 403 persist, recheck the gateway's task role policy, since missing inference-profile or foundation-model ARNs produce the same error.